`external_key.failed` and `external_key.recovered` in Claude Platform organization webhooks (beta) both depend on requests that use the customer-managed encryption key. Anthropic sees a refusal from your key management service only when a request uses the key, so without such requests `external_key.failed` might not arrive. `external_key.recovered` has a time limit: if no request uses the key within about a day of the last refusal, Anthropic stops waiting for a success, and you might miss the event.